A payments startup keeps the list of tools that Claude gets in each Slack channel in a config file, and a pipeline applies it. The developer now wants to add the incident channel, which a Claude Tag on-call setup manages.

The pipeline works by attaching and detaching Claude Tag Bundles, named sets of access such as connectors, repositories and credentials. The Claude Tag API (beta, Claude Enterprise organizations only) has two limits here. First, the Bundle that belongs to an on-call setup can be neither attached nor detached through the API. Second, in a channel or workspace that the on-call setup manages, the API can't change attachments.

The config should therefore exclude the on-call Bundle, along with the incident channel and any other place under that setup's management. On-call setups are documented at https://claude.com/docs/claude-tag/admins/setup-oncall.